The Chamelio connector, which links Claude to Chamelio's platform for in-house legal teams, has a prerequisite. It requires Chamelio's MCP feature, and that feature is turned on by the organization's Chamelio admin. Chamelio's listing on the Claude marketplace states this requirement alongside its description of what the connector can do.